A `status.type` of `closed` is what Anthropic puts in a Safety Case file once it has read a valid response from your team. The Safety Case file is the JSON file under `review-cases/` in your Case bucket (the Amazon S3 path) that asks you to investigate a set of messages in Enterprise Frontier Safeguards, a beta feature. Anthropic rewrites that same file to record the change. The `status.reason` field in the rewritten file is the next thing to read.